Validity, Signature, and Key are three requirements on a server certificate that you issue for a Claude Enterprise MCP tunnel. Validity means that the certificate is within its validity period. Signature means SHA-256 or stronger. Key offers two choices: RSA at 2,048 bits or larger, or ECDSA on the named curve P-256, P-384, or P-521. All three apply only when you are the one issuing the server certificate.